`--debug` output in Claude Code became more informative in version 2.1.296 (October 9, 2026). It started naming unrecognized frontmatter fields in custom agent files, with a hint when a typo is likely. It also began logging command hooks on tool calls, prompts, SessionStart and Stop when they finish, recording each hook's command, plugin, outcome and duration so that a slow hook is identifiable.